**When a temporary raise ends**

If a Claude Enterprise member's spend limit increase request is approved automatically, the member's per-user limit is raised for the rest of the period and reverted by Anthropic some time after the raise expires, unless a different amount is set first. Three fields describe the raise in Claude API responses: `expires_at`, `spend_limit_increase_request_id` and `reverts_to`, the last of which can take the form `{"type": "amount", "amount": "50000"}`. They are grouped in the spend limit's `auto_raise` object.